# Comparing fast mode across Claude Opus versions

A team that wants fast mode on an Opus model has to settle the version and the platform together, because the three recent versions are treated differently.

| | Claude Opus 5 | Claude Opus 5.5 | Claude Opus 5.6 |
|---|---|---|---|
| Fast mode | Research preview on the first-party Claude API | Available | No, unless the Fast Mode docs page lists it |
| Price | $10 / $50 | $8 / $40 | Not applicable unless listed |
| Beta flag | `fast-mode-2026-02-01` in Messages API requests | None | Not applicable unless listed |

Claude Opus 5.5 is both cheaper in fast mode and simpler to call than Claude Opus 5, as no beta flag is involved. A newer version number does not imply support, so check the Fast Mode page before planning around Claude Opus 5.6.

The platform then narrows the choice:

- **Claude API:** fast mode is offered on both Claude Opus 5 (with the beta) and Claude Opus 5.5.
- **Microsoft Foundry:** Claude Opus 5.5 has fast mode only when hosted on Azure, through a separate deployment named `claude-opus-5-5-fast`.
- **Google Cloud Vertex AI:** just Claude Fable 5.2 and Claude Mythos 5.2 have fast mode, joined by Claude Opus 5.6 if the Fast Mode page lists it for that platform. Claude Opus 5 and Claude Opus 5.5 do not have it there.
- **Claude Platform on AWS and Amazon Bedrock:** fast mode is unsupported.

A Vertex AI application on Claude Opus 5.5 therefore has two routes to fast mode: change the model to Claude Fable 5.2 or Mythos 5.2, or keep the model and change to a platform that offers it.